**Append-only history on Claude Fable 5.2**

Append-only history means that a Messages API conversation only gains new turns while everything earlier stays unchanged. Claude Fable 5.2 calls for it when your code builds `messages`, because each `thinking` block is valid only against the `system` prompt, `tools` and messages before it. Three practices maintain it. Freeze `system` and `tools` when the session starts. Make later changes through `role: "system"` messages, on platforms where mid-conversation system messages are available. Trim context on the server, with compaction or context editing.